**How do I get Claude to teach from where I'm actually confused?**

*Every explainer I read starts from zero or skips the bit I'm missing. I heard Claude can work out the gap for me. What do I type to begin? Do I need to upload anything?*

Give Claude two things: the concept you're stuck on and what you do understand. Claude builds the explanation from there. With Claude Opus 5.5, that means diagnostic questions first, until it finds the specific point where your reasoning breaks. "I understand basic probability but I can't follow base rate arguments" is a sharper opening than "I don't understand statistics." No files are needed for the diagnostic. Attach a CSV or XLSX export only if you want a workbook built from your own numbers.